While debugging, Theo, a backend developer at a travel startup, notices that his inference requests never specify a geography. He wonders which one applies, which others are permitted, and where the Workspace's data is stored.

The `anthropic_workspaces` data source in the Anthropic Terraform provider answers all three under `items.data_residency`, in read-only attributes. `default_inference_geo` is applied when requests omit the parameter, and its values are "global" and "us". `allowed_inference_geos` lists the permitted inference geo values; the API value "unrestricted", meaning all geos are allowed, appears here as the one-element list `["unrestricted"]`. `workspace_geo` is the geographic region for workspace data storage; its available value is "us", and it is immutable after creation.

```hcl
data "anthropic_workspaces" "all" {}

output "residency" {
  value = { for w in data.anthropic_workspaces.all.items : w.name => w.data_residency }
}
```